**What estate-and-tax-brief writes, and what it says it never does**

The estate-and-tax-brief skill in Anthropic's Claude for Financial Advisors plugin makes only one kind of write: follow-up tasks in the CRM. These tasks are optional, they need the advisor's approval, and they are created from flags that have been approved. The skill also states four things that it never does. It never drafts trust language, gives legal advice, retitles an account or changes a beneficiary.